**`server_timeout_minutes` under Resumable Messages in a batch**

`server_timeout_minutes` is unavailable to a Claude Message Batch request that enables Resumable Messages (beta). The Java and PHP SDKs call the field `serverTimeoutMinutes`, and C# and Go call it `ServerTimeoutMinutes`. With no way to set it, the default server timeout is the one that matters, and a batch request that reaches it might continue running instead of stopping. Should the request pause, it resumes in the same way as any other pause.